Two layers of retry protect each recording transfer in the Zoom plugin's Recording Download Pipeline example. The inner layer is the `async-retry` package, used within the `downloadWithRetry` function that uploads a Zoom recording to S3. The outer layer applies to the whole queued job and is configured when the job is added:

```javascript
{ attempts: 3, backoff: { type: 'exponential', delay: 5000 }}
```

That object allows three attempts per job with exponential backoff, and it is the options argument of the Bull queue's `add` method.